The owner of a small fabrication company has no developer on staff. She tells Claude, "build us the connector," and expects to find something running by the end of the conversation.

The custom-connector skill in the Claude for Manufacturing plugin requires the reply to correct that expectation with a fixed sentence: "A Claude skill produces artifacts; it does not stand up or host infrastructure." The same sentence must appear in every refusal of write scope, meaning any reply that declines permission to change data in the customer's system.

What the skill produces depends on the access route that the system supports. It may be a wrapper around a documented API, a database view definition, a Zap specification for a Zapier bridge, or an export specification. An engineer, a DBA or IT then deploys it, so the owner still needs someone in one of those roles.